**Q: Does the example `test` command stop after running the tests, or is there more to it?**

There is more. The `test` command belongs to `code-quality`, the sample Claude Code plugin in the `plugin-structure` skill of the `plugin-dev` plugin (repository `anthropics/claude-plugins-official`). Its file, `commands/test.md`, tells Claude to identify the test framework (Jest, pytest, RSpec, etc.), run all tests, generate a coverage report and identify untested code. After the tests complete, the command has Claude offer three follow-ups: fixing failing tests, generating tests for untested code using the plugin's `test-generator` agent, and updating documentation based on test changes. These are offers, not automatic steps.